Keycloak configuration tests for the workload authorization grants of a self-hosted Claude Managed Agents deployment all run in the same order. The administrator changes one realm setting, has the test agent (an agent whose Keycloak user has every scope's role) call a tool, and then undoes the change. Once the change is undone, the identical call must succeed. Every call requires a new session, along with a vault credential that has every scope.